A dashboard for an aircraft-modelling club's help bot reports just 50 tokens of input per question, although every request carries a 200k-token reference manual. The developer suspects that the manual is being dropped.

Nothing is missing. With prompt caching on the Claude Messages API, `input_tokens` counts only the uncached tokens after the last cache breakpoint (the last `cache_control` position). The usage object splits input across three fields:

```text
total_input_tokens = cache_read_input_tokens + cache_creation_input_tokens + input_tokens
```

`cache_read_input_tokens` holds tokens retrieved from cache, and `cache_creation_input_tokens` holds new tokens being written to it. For the cached manual plus a 50-token question, the values are 200,000 read, 0 created and 50 input, for a total of 200,050. The dashboard should add all three, since this breakdown matters for understanding both costs and rate limit usage.